**Before adding a second model, what can I tune on just one?**

*A colleague is pitching a multimodel design. I'd like to know the single-model options on the Claude Platform first.*

Five levers decide where one model lands between cost and intelligence:

1. Model choice
2. Effort level
3. Re-running failures at a higher setting
4. Budgets and caps
5. An elapsed-time clock

These are tradeoffs, exchanging cost for intelligence, unlike free wins such as prompt caching. The starting point depends on your model. When a newer version of it exists, test that upgrade first. When there isn't one, begin with an effort sweep, which means comparing effort levels on the model you already run.